Users of a trip-planning app stare at a spinner while the agent composes a long itinerary, and then the whole text lands at once. The front-end developer has thought about faking a typing animation, though that would only begin after the reply was complete.

For an app built on Claude Managed Agents, event deltas supply real text earlier. They are live previews of the agent's response text, delivered on the session event stream while the model is still generating that response.

The app reads the session event stream and displays the preview text as it comes in. A traveler can begin reading the first day's plan while later days are still being written. Since event deltas cover the agent's response text, the itinerary pane of the interface is the natural place to show them.